A software vendor dedicates one Workspace to a single customer, and its developer wrote middleware to check that each Claude request names that customer's profile. She wants the API to enforce the check.

Setting `user_profile_id` through the Claude API's Update Workspace endpoint (`POST /v1/organizations/workspaces/{workspace_id}`) attaches a user profile to the Workspace. Every inference request through that Workspace must then name this user profile; the API rejects a request that names none or a different one.

```json
{
  "user_profile_id": "uprof_01SDCCSbTxrXDpWc1phhtcfK"
}
```

Once set, the value can't be replaced or removed, and sending the same ID again changes nothing. The user profile can't be deleted until every Workspace that has it is archived. The default Workspace can't have a user profile, nor can one be set where the Workspace's External Key isn't bound to it.